When a PHP project that is about to call the Claude API has no HTTP client installed, adding Guzzle fills the gap:

```sh
composer require guzzlehttp/guzzle
```

Guzzle is added because the Anthropic SDK for PHP depends on having an HTTP client that follows PSR-18, the PHP standard for HTTP clients. The requirement is for PSR-18, and Guzzle is the suggested choice when nothing suitable is present. If another PSR-18 client is already installed, the command can be skipped.